"It's an admin credential, so how can it be forbidden?" asks a developer at a craft-brewery group on Claude Enterprise. Her script reads organization events with a key made in Claude Console, yet each request for uploaded files comes back as a 403.

The script is calling the Compliance API with a Console Admin API key. That key type gives Activity Feed access, meaning the log of who did what and when. Content and directory endpoints, such as chats and files, require scopes that only a Compliance Access Key created in claude.ai can carry.

The 403 names the scope that the endpoint family requires: `read:compliance_user_data` for files, for example, or `read:compliance_org_data` for roles and groups. Another Console Admin API key won't help. The primary owner or an organization owner needs to create a Compliance Access Key in claude.ai with the required scope.